# Review: a draft custom role for Claude Tag administration

An Owner on the Enterprise plan drafted a role for Priya, who currently holds the built-in Admin role. She is meant to administer Claude Tag in Slack, appoint channel managers (members who set up Claude in specific channels), adjust session retention, and install the Claude GitHub App. The draft, created with **Add role** under **Organization settings > Roles**, looks like this:

```text
Admin permissions tab
  Product controls > Claude Tag Admin: Can manage
Capabilities tab: unchanged
Connectors tab: unchanged
Assigned groups: none
```

**Correct as drafted.** **Claude Tag Admin** is set to **Can manage**, and the **Capabilities** and **Connectors** tabs are left as they are.

**Missing Admin controls.** Moving Priya to the **Custom** role type removes her from the built-in Admin role. Before selecting **Save**, set **User Management** to **Can manage** and **Analytics** to **Can view**, both under **Admin controls**.

**Channel managers.** Adding and removing them is open to Owners, and to a Claude Tag admin only when the role also sets **Identity & Access** to **Can manage**. Add that setting.

**Retention.** The permission doesn't cover **Retention period for Claude Tag sessions**. Either the role sets **Privacy** to **Can manage**, or an Owner makes the change.

**GitHub.** Installing the Claude GitHub App is outside the permission and needs an owner of the GitHub organization.

**No group.** A custom role applies to the members of the groups it is assigned to, so this draft reaches nobody. Add a group Priya already belongs to on the role's **Details** tab, or use **Add group** at **Organization settings > Groups**, choosing the role under **Roles** and Priya under **Members**.